**Tool results can be written by outsiders too**

A custom tool that returns a customer's comment delivers words your team did not write. So does an MCP server result, or an end-user message that your application passes along. Claude Managed Agents (beta) security guidance treats these the same as webpages, search results, tickets, emails, uploads and repository files, and calls them all untrusted input. Such text can direct the agent to `bash`, `write`, `edit`, `web_fetch`, `web_search`, an MCP or custom tool that writes or sends data, or any credentialed tool. Check which of these powerful tools and credentials the agent has whenever it reads that input.